A maintainer of an old hospital scheduling system keeps typing the same explanations into every new session with her coding assistant: how the modules fit together, which habits the team follows, where the traps are. She wants that knowledge written once and picked up whenever it is needed.

Brendan MacLean, principal developer of the Skyline protein analysis software at the University of Washington's MacCoss Lab, gives developers on legacy codebases a direct answer: invest in a skill library. Skills are an open format for giving agents capabilities and expertise, and he advises using them to encode domain knowledge that any Claude instance can load. In his own Claude Code setup, the root CLAUDE.md file only handles environment setup and points to documentation, while the expertise lives in skills. These can be triggered manually or automatically, and he gives his most critical ones explicit loading conditions.